On Xcode 27, simulated iPhones and iPads are managed in Device Hub. On Xcode 26 and earlier versions, the place to manage them is the menu item **Window > Devices and Simulators**. These software simulators, and not real phones or tablets, are the devices that Claude runs your app on when you use the iOS Simulator pane, a public beta feature of Claude Code Desktop for macOS.